# Code review: a bash script that validates marketplace branches

The script below, written for a Claude Enterprise organization, calls the Plugins API endpoint Validate Plugin Marketplace Repository to check whether each branch of a public GitHub plugin marketplace would synchronize into claude.ai.

```bash
for branch in "${BRANCHES[@]}"; do
  curl --fail https://api.anthropic.com/v1/organizations/plugin_marketplaces/validate_repository \
      -H 'Content-Type: application/json' \
      -H "Authorization: Bearer $ANTHROPIC_API_KEY" \
      -d "{\"repository_url\": \"https://github.com/example-org/example-marketplace\", \"ref\": \"$branch\"}"
done
```

**Missing header.** The request sends neither `anthropic-beta: ce-plugins-2026-09-01` nor `anthropic-version`. Skipping the beta header is allowed, but then `anthropic-version` has to be present.

**HTTP status is treated as the verdict.** A private or missing repository, or a branch or commit that does not exist, comes back as a report with `valid: false` rather than as an error. The script needs to read `valid`.

**Unchecked `ref` values.** An empty `$branch` yields a 400, as does one over 255 characters, one containing `..`, or one with a character outside ASCII letters, digits, `.`, `_`, `-`, `+` and `/`. A misspelled but well-formed name is read as a branch and gives `valid: false`.

**No pacing.** The organization gets 10 requests per minute, shared with Validate Plugin Marketplace Archive, and each call also uses part of the 300 per minute shared by Plugins API `GET` requests.

A single correct request looks like this:

```bash
curl https://api.anthropic.com/v1/organizations/plugin_marketplaces/validate_repository \
    -H 'Content-Type: application/json' \
    -H 'anthropic-version: 2026-10-21' \
    -H "Authorization: Bearer $ANTHROPIC_API_KEY" \
    -d '{"repository_url": "https://github.com/example-org/example-marketplace", "ref": "main"}'
```